A team that wants questions answered and code changes implemented inside its GitHub pull requests and issues can use a general-purpose action built on Claude Code. It activates according to the workflow context, such as an @claude mention or an issue assignment. The tool is called Claude Code Action, and its source lives on GitHub at anthropics/claude-code-action.